**My validation report shows `marketplace_sync_manifest_not_found`. Is that an HTTP error code, and which field does it belong to?**

It isn't an HTTP error. It is a value of `manifest_error_code`, the one shown in the example 200 report for Validate Plugin Marketplace Archive (`POST /v1/organizations/plugin_marketplaces/validate_archive`), a Plugins API endpoint for Claude Enterprise organizations. That field is a stable identifier for `manifest_error`, which is set when nothing could be validated: the archive couldn't be read, or `marketplace.json` is missing, malformed or over a limit. This code isn't among those worth retrying later, such as `marketplace_host_timeout` or `marketplace_validate_network_error`, so it usually means something needs fixing. Read `manifest_error` for the description. More codes may be added.